Working out the price of a Claude request that uses several features means applying each relevant adjustment, not picking one. A fast mode request on Claude Opus 5.6 starts from $8 input and $40 output per million tokens; US-only inference adds the 1.1x data residency multiplier, and cached content is priced with the prompt caching multipliers on top of those fast mode rates. Caching multipliers likewise stack with data residency and with the Batch API discount. The one pairing that can't occur is fast mode with the Batch API.